For convenience, a kayak rental network mirrors all its container images in a registry of its own. Its engineer has an update ready for the software connecting Claude to the reservations tool and asks when the copy should be made and what the deployment should reference.

With an MCP tunnel in Claude Enterprise, verification comes first. The engineer runs cosign 3 or later against the Helm chart, the `tunnel-gateway` proxy image and the `tunnel-client` image, using digests from the MCP tunnel releases page. Three `Verified` lines, one per artifact, clear the release. It is then deployed by those same verified `sha256:` digests, and an organization that wants a private registry copies the verified release there. If fewer than three lines appear, the release isn't deployed, and the engineer looks for the fix for the failed verification.